**Claude doesn't know this week's prices in our catalog. Would more thinking fix that?**

It won't. Thinking, the reasoning Claude does before answering, adds no facts. Whether it thinks briefly or at length, Claude draws on the same three things: your prompt, any tool results, and its training.

For a gap like current prices, get the data into one of those inputs. Put the prices in the prompt, or return them as a tool result. Thinking then helps with what comes next, such as testing approaches and checking results against the numbers you supplied. On Claude Platform, treat thinking as room to work with available information and never as a lookup.